**Q: In the OpenShell quickstart for Claude Managed Agents, am I right that allowing a host for `/usr/local/bin/ant` also opens it to the agent's shell?**

Yes. An NVIDIA OpenShell network rule matches a program or any of its parent processes, so a rule naming `/usr/local/bin/ant` also covers the agent's shell. When you adapt the quickstart, write one rule per host under `network_policies` in `policy.yaml`, the file that defines what a sandbox may reach. Name the narrowest `binaries` and the narrowest `access` or `rules` that work. This rule allows `curl` read-only access to one host:

```yaml
  example:
    name: example
    endpoints:
      - host: example.com
        port: 443
        protocol: rest
        enforcement: enforce
        access: read-only
    binaries:
      - path: /usr/bin/curl
```